ClaudeForFoundationModels 0.1.4 was released on 2026-07-24 in the anthropics/ClaudeForFoundationModels repository and added the model `claude-opus-5`, its only listed feature. It predated version 0.2.0 of 2026-09-09, the release whose breaking change adopted Xcode 27 beta 5 and began replaying assistant turns as the API sent them.